**How do I get a dropdown that lists every region in my data without typing the options by hand?**

The build-dashboard skill in the data plugin of Anthropic's anthropics/knowledge-work-plugins repository handles this with a small HTML pattern and one helper. The markup is a `<select>` in a `filter-group` div. It starts with only an "All" option and calls `dashboard.applyFilters()` whenever the selection changes:

```html
<div class="filter-group">
    <label for="filter-region">Region</label>
    <select id="filter-region" onchange="dashboard.applyFilters()">
        <option value="all">All Regions</option>
    </select>
</div>
```

The helper `populateFilter(selectId, data, field)` fills in the rest. It leaves the "All" entry in place, collects the distinct values of the chosen field in sorted order, and appends one `<option>` for each:

```javascript
const values = [...new Set(data.map(d => d[field]))].sort();
```